Staff at a public sector organization tell the help desk that signing in to Claude looks different this morning. Rafael, the identity engineer, wants to know whether someone edited the single sign-on setup or switched magic links on or off.

In the Claude Compliance API feed, `GET /v1/compliance/activities`, the `claude_pubsec_identity_configured` activity records that the SAML identity provider (IdP) configuration was updated for a public sector organization.

```
GET /v1/compliance/activities?activity_types[]=claude_pubsec_identity_configured
```

Each record carries two booleans, `idp_saml_config_updated` and `magic_link_toggled`, which speak to his two suspicions. A third boolean, `magic_link_enabled`, is optional and can be null, so his query can't count on it being filled in. The record's `actor` identifies who or what performed the update.